**Giving a Claude Code mod the whole terminal**

Diego is building a mod, an extension to Claude Code that shows its own pane. His is a keyboard-driven log browser. It feels cramped when it shares the screen, and he wants it to respond to the arrow keys the moment it opens.

Claude Code 2.1.334 (December 1, 2026) added two options for mods that address both needs:

- `placement: "full"` lets the mod's pane fill the terminal in fullscreen mode until the user presses Esc.
- `autoFocus` on the mod's `Client` makes that `Client` take keys from the start.

With both set, Diego's log browser occupies the terminal and accepts keystrokes immediately, and Esc ends the full-terminal view. The fill behavior applies in Claude Code's fullscreen mode, so he should test the mod there, on version 2.1.334 or later.